A plant geneticist used to gene expression work asks how to choose which open regions to keep from her single-cell chromatin data.

According to the PeakVI reference in the scvi-tools skill of Anthropic's Bio-Research plugin, peak selection for ATAC data is less established than for RNA-seq. (PeakVI is a deep generative model for single-cell ATAC-seq.) The reference offers three options. The first keeps the 50,000 most accessible peaks:

```python
peak_accessibility = np.array(adata.X.sum(axis=0)).flatten()
top_peaks = np.argsort(peak_accessibility)[-50000:]
adata = adata[:, top_peaks].copy()
```

The second uses scikit-learn to keep high-variance peaks, which it calls the most informative for clustering:

```python
from sklearn.feature_selection import VarianceThreshold

selector = VarianceThreshold(threshold=0.05)
selector.fit(adata.X)
adata = adata[:, selector.get_support()].copy()
```

The third keeps peaks within promoter regions or gene bodies. That option requires peak annotation, so she can use it only once her peaks are annotated with genes.